**Server names and characters in Claude Code's `managedMcpServers`**

`managedMcpServers` is an object keyed by server name that an administrator uses to provide remote MCP servers to Claude Code users on v2.1.259 or later. Each server name may use only letters, numbers, hyphens, and underscores, so names like `search` and `records` pass. In addition, no key or value in an entry may contain control characters or invisible formatting characters. Claude Code drops an entry that fails either check and records a notice viewable with `/status`.